# Recipe: editing a spreadsheet with Claude computer use

Suppose Claude Opus 5.5, called through the Claude API with the `computer_toolset_20260801` toolset, must update a column of values in a desktop spreadsheet. The toolset gives Claude member tools for screenshots, the mouse, and the keyboard, and your application runs each call. Spreadsheets touch several known limits of computer use.

**Selecting cells.** Implement the fine-grained mouse actions `left_mouse_down` and `left_mouse_up`, and support modifier-key combinations. Together these are the means of picking out individual cells. Allow room for retries, because a complex spreadsheet operation might still take multiple attempts.

**Reaching rows off screen.** The scroll action takes a direction (up, down, left, or right) and an amount. Some applications don't respond to it. When the view stays put, a keyboard alternative such as Page Down can move it.

**Writing the prompt.** Claude Opus 5.5, like other models doing computer use, might pick the wrong tool, hallucinate a tool choice, or solve a problem by an unexpected route. Reliability might also drop in niche applications or when multiple applications are in play at once. A task that copies figures from an uncommon accounting program into the spreadsheet meets both conditions, so prompt such complex tasks carefully.

**Finding out why a cell was missed.** Coordinates are another weak point: the model might make mistakes or hallucinate when it outputs a specific position. Summarized thinking output shows the reasoning behind an action and helps identify the issue. Models that support the toolset, Claude Opus 5.5 included, omit thinking text by default, so set `display: "summarized"` on the thinking configuration before you start debugging.